**Should I export `ANTHROPIC_AUTH_TOKEN` in my shell profile?**

*I use an access token in `ANTHROPIC_AUTH_TOKEN` for cURL calls that create Managed Agents sessions. I figured I'd export it globally for convenience. Federation is already configured on this machine, so that would still win, right?*

The order is the reverse. When `ANTHROPIC_AUTH_TOKEN` is set, it outranks your Workload Identity Federation settings. Federation is the setup in which your workload's identity token is exchanged for an access token, and a global export would put the variable ahead of those settings in every shell that loads the profile.

Keep the variable out of your profile. Set it only in the shell where you run the cURL request that creates the Claude Managed Agents (beta) session, and leave it unset in the others.